A contributor to the Anthropic SDK for TypeScript wants to keep a utility out of users' view, so he writes a comment at the top of the file marking it `@internal`. The first statement below that comment is an `import`. Lint then fails, and he can't see why.

The SDK's build drops any statement whose doc comment contains `@internal` from the published types. That includes an `import` under a file-header comment, which is what his tag removed. For this reason the repository's CLAUDE.md says to tag only a declaration that no published type refers to.

The failure appeared in `./scripts/lint` because that script type-checks the built declarations, and the generated tests against them, so a tag that breaks either one fails there. He takes `@internal` out of the header comment and puts it only on declarations that no published type uses.